An IAM policy on Claude Platform on AWS can refer to a specific workspace, either granting access to it or denying it. On this platform the cloud provider's IAM is what controls access to workspaces. Custom Skills, the Agent Skills that you upload, are accessible to their whole workspace, so such a policy also determines who can reach the Skills stored there. Review this access model before relying on workspaces to separate tenants.